A category name followed by its sub-items in parentheses is a compact way to spell out what a Claude legal summary should capture. Written once per category and gathered into a Python list of strings, the entries for a sublease agreement look like this:

```python
details_to_extract = [
    "Parties involved (sublessor, sublessee, and original lessor)",
    "Property details (address, description, and permitted use)",
    "Term and rent (start date, end date, monthly rent, and security deposit)",
    "Responsibilities (utilities, maintenance, and repairs)",
    "Consent and notices (landlord's consent, and notice requirements)",
    "Special provisions (furniture, parking, and subletting restrictions)",
]
```

The variable that holds these key points is named `details_to_extract`.